**Frequent small clears versus occasional large ones**

An agent session on the Claude API that runs for many turns piles up history, and dropping older content reduces what each call must read. Removing a little at a time is a poor pattern, because every removal restarts the prompt cache from that point. Clearing a large amount at once makes the restart pay for itself. The feature that does this clearing on the server is context editing, and its use should come with an eval that checks whether the model still recalls what the task depends on.